Claude Code had a role in JPMorganChase's infrastructure and operations work, according to an Anthropic article dated November 9, 2026. The firm's infrastructure and operations teams used it for three tasks: monitoring, alerting and root cause analysis. Anthropic listed these uses while describing how JPMorganChase was rolling out Claude to more employees across the firm.